**What flag switches self-hosted Claude Managed Agents from a Foundry key to Microsoft Entra ID?**

You make the switch by leaving `ANTHROPIC_FOUNDRY_API_KEY` unset. A self-hosted Claude Managed Agents server with `inference.provider` set to `foundry` then obtains a Microsoft Entra ID token for one of three kinds of identity:

- a service principal, for which you set `AZURE_TENANT_ID`, `AZURE_CLIENT_ID`, and `AZURE_CLIENT_SECRET`
- a workload identity on Azure Kubernetes Service
- a managed identity

In every case, the identity must hold an Azure role on the Microsoft Foundry resource that permits calls to its model deployments. Keep in mind that the Kubernetes server chart passes no Azure variables, so on Kubernetes you use workload identity.